The `resources` parameter of `client.beta.sessions.create` mounts an already uploaded file into a Claude Managed Agents session. In the Python SDK, a file entry has three keys: `type` set to `"file"`, `file_id` holding the upload's ID, and `mount_path` giving the mount location. It is passed in the same call as `agent` and `environment_id`. Below, `agent`, `environment` and `file` are objects created earlier.

```python
session = client.beta.sessions.create(
    agent={"type": "agent", "id": agent.id, "version": agent.version},
    environment_id=environment.id,
    async_tools={"type": "enabled"},
    resources=[{"type": "file", "file_id": file.id, "mount_path": "/data.csv"}],
)
```